**`inputSchema` and `outputSchema` rules for MCP tools**

`inputSchema` is the field of a Model Context Protocol (MCP) tool definition that defines the expected parameters. The 2026-07-28 specification says it MUST be a valid JSON Schema object, so `null` is not an acceptable value. When the schema has no `$schema` field, it defaults to JSON Schema 2020-12. The optional `outputSchema`, which defines the tool's expected output structure, has that same 2020-12 default when `$schema` is absent. This valid `inputSchema` omits `$schema`, so 2020-12 applies:

```json
{
  "type": "object",
  "properties": {
    "location": { "type": "string" }
  },
  "required": ["location"]
}
```